Testers on Marek's team run his iOS prototype in the simulator, and new colleagues often launch it before they have entered any key. He would like the app to notice that no credential is present and ask for one.

The prototype talks to Claude through Claude for Foundation Models, a beta Swift package for Apple's Foundation Models framework on iOS 27 and the other OS 27 releases. The package's error type, `ClaudeError`, has a `missingCredential` case, and an app can catch it and respond by prompting for an API key:

```swift
do {
  let response = try await session.respond(to: prompt)
  print(response.content)
} catch ClaudeError.missingCredential {
  // Prompt for an API key.
} catch {
  // Other errors.
}
```

API keys suit simulator iteration. A key bundled in a shipping app can be extracted, so Marek should not release with one. The recommended `.appAttest` mode ships no key and requires a physical device.